# The Rotate Tunnel Token endpoint of the Claude API

In the Claude API's Tunnels API, a tunnel has a connector token, and a connector presents that token when it opens a connection. To replace the token, a developer calls Rotate Tunnel Token:

```
POST /v1/tunnels/{tunnel_id}/rotate_token
```

The call rotates the token of the tunnel named in the path and hands back a fresh value. Its effect is narrower than the word "rotate" might suggest. The current token is invalidated for new connections, but connections that are already established are not severed. A connector that is connected at the moment of rotation therefore keeps its existing connection. The change matters the next time the connector starts: a connector restarted after the rotation must use the new token value, since a restart opens a new connection and the previous token is no longer accepted for those.

The Tunnels API is in research preview. Every request to it, including this one, requires the header `anthropic-beta: mcp-tunnels-2026-06-22`. Research preview also carries a warning about stability: the API may change without a deprecation period, so code that depends on it can need updates with no transition window beforehand.